Five sticky notes line the monitor of a developer connecting a bike-share company's dock-status MCP server to Claude: make a tunnel, create a certificate authority, issue a server certificate, upload the authority, copy the token. He plans to spend the afternoon doing each by hand.

One command covers all five. MCP tunnels on Claude Platform (in research preview) include a setup component, and its `setup init` subcommand works through the list. It attaches to an existing tunnel, or creates one when no tunnel ID is supplied. It then generates a CA (certificate authority) and a server certificate, registers the CA, retrieves the tunnel token, and writes all outputs to the destination given by `--output`.

```bash
docker compose run --rm setup init \
  --api-url "$API_URL" \
  --output dir:/path
```

Here `API_URL` holds the Claude API base URL. The command authenticates through Workload Identity Federation.